An audiobook publisher's manuscript-annotation service calls Claude through Microsoft Foundry, and its requests carry the beta header `server-side-fallback-2026-06-01`. The team now wants to write its own retry after a refusal, so that a second model can pick up a half-finished annotation, and wonders whether the header must change first.

That kind of retry uses fallback credit, a beta feature of the Messages API. A refusal returns `fallback_credit_token`, which lowers the retry's caching cost and can let the second model finish a partial answer. On Microsoft Foundry, the Claude API, Claude Platform on AWS and Claude Models on Google Cloud (Anthropic managed), any one of these headers meets its requirement:

- `fallback-credit-2026-07-01`
- `server-side-fallback-2026-07-01`
- `fallback-credit-2026-06-01`
- `server-side-fallback-2026-06-01`

The existing header therefore qualifies. It has to be present on the first request as well as on the retry, and the retry can't set `fallbacks`.